**Q: Will the wording that privacy-legal's policy-monitor suggests sound like our policy, and how specific does it get?**

The quality standards in the policy-monitor skill (privacy-legal plugin, anthropics/claude-for-legal) address both points. Suggested language should match the voice and style of the existing policy, and the skill says to read the actual policy document before drafting, not just the summary in the plugin's config file, CLAUDE.md. On detail, the language should be specific enough to be meaningful but not so specific that routine changes break it. The skill's illustration is that "service providers who assist us in operating our business" ages better than naming every vendor.